`pulse_model.json` is the file from which the morning-plant-pulse skill in Claude for Manufacturing builds its Operations page. Written by `pulse_compute.py`, it has twelve keys: `context`, `freshness`, `normalizations`, `today`, `periods`, `downtime`, `data_problems`, `exceptions`, `lockout`, `diagnoses`, `week_over_week` and `checks`. Keys carry page rules. Every assumption in `context` must go in the freshness banner or the run notes, in its own words. Figures from `week_over_week` are labelled "from this run's exports, not stored history" unless stored records were read.